JWKS and short-lived JWTs offer a way to raise the cost of localhost impersonation without platform-specific attestations, as Model Context Protocol (MCP) proposal SEP-991 on Client ID Metadata Documents describes (created 2025-07-07, now a Final historical record). The attack reuses a legitimate client's metadata URL and localhost port to intercept an authorization code. A server-side component hosted by the client developer signs the JWTs and could attest to the client's identity by other means, such as the client's standard login flow. Short lifetimes reduce the risk of credential compromise and replay without eliminating it, because an attacker could still proxy requests to the legitimate client's signing endpoint.